With a role ID and a secret ID from the Vault team in hand, the operator of an esports tournament bot is stuck: the server was installed on Kubernetes from its chart, and she sees no way to get the secret ID into the pod as a file.

The self-hosted Claude Managed Agents server Helm chart can mount it for the `approle` login to HashiCorp Vault:

1. Store the secret ID in a Secret in the server's namespace, for example under the key `secret-id`.
2. Name that Secret in the chart's `server.extensionFiles.secretName`.
3. Point `approle.secret_id_file` at the mounted path.

The chart turns each key of that Secret into a file under `/run/cma-server/extension-files/`, which gives this setting:

```yaml
secret_store:
  type: hashicorp_vault
  address: https://vault.internal:8200
  prefix: cma-server/prod/
  approle:
    role_id: <role-id>
    secret_id_file: /run/cma-server/extension-files/secret-id
```